After two years of building a recipe recommendation service, a small team has lost track of the credentials its cron jobs, staging servers and old prototypes use to call Claude. Their inventory is a wiki page that nobody trusts. They want a weekly job that pulls the real list.

The Admin API on Claude Platform lists and updates an organization's API keys at `/v1/organizations/api_keys`. The Python SDK, in releases from August 26, 2026 on, exposes this as `client.beta.organization.api_keys`, with `list` and `update`. The weekly job needs only the first:

```python
for key in client.beta.organization.api_keys.list():
    print(key)
```

The iterator fetches additional pages automatically. To change an existing key, the team calls `update`. The `ant` CLI spells the resource with a hyphen: `ant beta:organization:api-keys list` and `ant beta:organization:api-keys update`.